`/cost`, the status line, `--max-budget-usd` and the SDK's cost figures were all updated in Claude Code 2.1.296 to use a new price for Sonnet 5.5 cache reads. They now count those reads at $0.10 per million tokens, where they previously used $0.20. The figure is specific to Sonnet 5.5, since the price of a cache read differs by model.